Omar has finished checking 30 journal entry approvals, and two lacked a signature. He is unsure what to record beyond the count and how to phrase his verdict.

In the workpaper layout of the audit-support skill, from Anthropic's finance plugin in the knowledge-work-plugins repository, two parts of a SOX control test record cover this. Test execution documents the population and its size, the sample selection details (method and items selected), a pass or fail result for each item with the specific evidence examined, and every exception with a full description. Omar's two unsigned entries each get written up there.

The conclusion then states one overall assessment: effective, deficiency, significant deficiency or material weakness. It adds the basis for that assessment, an impact assessment for any exceptions, and any compensating controls considered, if applicable. Qualified financial professionals should review the result.